**Q: What's the quickest way to find out what happens to the work I share with Claude?**

Have Claude read the policy. Start a new chat at claude.ai and send this prompt:

```
Read this privacy policy: https://www.anthropic.com/legal/privacy

Answer the questions below from this document only.
1. How is my data used, and stored?
2. Is my data used to train models, and what choices do I have?

For each question, give me a short answer, and cite the specific language from the privacy policy.
```

Then look up each quote in the policy to confirm it. On a Team or Enterprise plan, a different document applies: Anthropic's Commercial Terms and Data Processing Addendum, or your institution's own agreement. Ask your administrator which one covers you and give Claude that document instead.